# Support reply: plug-in tools and failing results

**The customer wrote:** "Our agent on the Claude Messages API loads plug-in tools with `tool_addition` blocks and runs on a message thread. Results for slow plug-ins return 404. When we unload tools, we sometimes get 400."

**Our reply:**

Thanks for the details. These are two separate issues.

*The 404.* Mid-conversation tool changes are in beta, and a custom tool that a `tool_addition` block defines can have async calls. On a message thread, though, a running result (the call is still in progress) or a late result (sent afterward for an earlier call) for such a tool is expected to return `thread_not_found`. Replay the conversation from your own copy in a new create request that includes the result. Create requests take every result that a request without `thread` would take. The new thread can also expire, and on some threads each request with a later result fails the same way, so keep the handler in place.

*The 400.* Check whether your unload step withdraws the wait tool along with the plug-ins. Any request containing a running result or a late result must have the wait tool available after its last message, or the API rejects it with a 400 error.

*Unloading correctly.* Leave the plug-in's definition where it is and withdraw the tool with a `tool_removal` block. Calls that were already made still accept late results after the withdrawal, so you can deliver work that was in flight. If you run a model without mid-conversation tool changes, answer each further call to that tool with a `failed` result stating that the tool is no longer available.